**When the tool runner and token budgets reached C#**

C# developers looking for a tool runner in Anthropic's SDK first received one on 2026-04-16, as a beta feature. Token budgets and user profiles, the latter named `user_profiles` in the API, were introduced in the same release, and so was support for `claude-opus-4-7`. In the version history of the Anthropic C# SDK, this release is numbered 12.16.0.